**Plan wants to modify an Anthropic resource I just applied and never touched. My mistake?**

*Applied my agent config, ran plan again a minute later, and got a proposed update. Should I keep applying until it settles?*

Report it. After an apply with the Anthropic Terraform provider, the very next plan is supposed to come back clean:

```bash
terraform apply
terraform plan
```

The expected result of that second command is `No changes`. First make sure that the proposed change isn't one you made yourself. If it isn't, what you're seeing counts as a bug in the provider, which is currently in beta. File it in the issues of the GitHub repository `anthropics/terraform-provider-anthropic`, at https://github.com/anthropics/terraform-provider-anthropic/issues.